**Q: With no Westlaw or similar tool hooked up, does the privacy-legal reg-gap-analysis skill put a big warning banner on top of the plan?**

No. The skill, from Anthropic's claude-for-legal repository, tells Claude not to emit a standalone banner above the output. Before emitting the remediation plan, Claude is told to check whether a legal research connector is reachable for the session. That can be Westlaw, an EUR-Lex or regulator-site connector, or a firm-configured research MCP.

If none is configured, or none returns results, Claude records that in the **Sources:** line of the reviewer note. The warning also stays visible at the level of individual citations, because the per-citation `[model knowledge — verify]` tags remain inline.